For the setup error `maximum of 2 non-archived certificates` on a Claude Enterprise MCP tunnel, the fix has three steps:

1. With an Owner, revoke a certificate that no install uses. An install whose certificate authority (CA) is revoked fails requests at once.
2. Continue the setup. If you removed the install whose setup failed, add the cluster or host again; if you kept it, run setup again.
3. Test the tunnel with a tool call to confirm the fix.